**`disable-model-invocation` in Claude Code skills**

`disable-model-invocation` is a boolean field in the YAML frontmatter of a Claude Code skill's `SKILL.md`, with a default of `false`. Setting it to `true` prevents Claude from loading the skill automatically, which fits workflows that you want to start yourself by typing `/name`. The setting has two further effects. The skill is not preloaded into subagents, and it does not run when a session-scoped scheduled task fires with the skill as its prompt.

```yaml
---
name: deploy
description: Deploy the application to production
disable-model-invocation: true
---
```